**registry.pathway_interventions**

`registry.pathway_interventions` is a `project.json` list in Anthropic's Clinical Trial Forecast skill holding 5-25 registry intervention names for drugs on the same target or pathway and for direct competitors. Names are INNs or sponsor codes, one drug per entry, spelled as the registry lists them, and never a brand name, class name or dose. The drug under test is included when it is public, while old generic drugs with huge unrelated trial footprints are left out. Trials of these drugs are pulled in any condition, because phase 2 to phase 3 pairs in the class are the model's anchor.